**`claude_apps_tagged_request_count` in List User Activity**

`claude_apps_tagged_request_count` counts a user's requests to Claude models that ran under a tag, across all products. List User Activity (`GET /v1/organizations/analytics/users`, beta, Claude Enterprise plan, `read:analytics` scope) returns it. A request in a project counts when the project has a tag, and any other request counts when its chat or session has one. A recent day's count can still grow. The value is null when:

- tags aren't available to the organization
- the date range is over 31 days
- rows are grouped
- the request filters by `rbac_group_id` or `project_id`
- the counts can't be read